Amara asked Claude Code for a link she could send her manager, showing three database migration options side by side. She got an HTML file on her laptop instead of a link.

What she wanted was a Claude Code artifact, a live web page published from a session to a private URL on claude.ai. Artifacts require every availability condition to hold at once. When one is not met, Claude writes a local HTML file or says it cannot publish.

Amara has six conditions to check:

- **Plan:** Pro, Max, Ultra, Team, or Enterprise.
- **Authentication:** a session backed by a claude.ai account.
- **Model provider:** the Anthropic API.
- **Organization policy:** HIPAA and Zero Data Retention not enabled.
- **Encryption keys:** no customer-managed encryption keys, unless an Owner turned artifacts on.
- **Surface:** a supported one, such as the CLI or VS Code extension.